**Q: I invited an outside reviewer to my Claude artifact as a Commenter, but he can't leave comments. Any idea why?**

Check two things. People invited by email (in beta) can't comment on a sheet, and they can't comment on any artifact that is also shared with "Anyone with the link." Either condition blocks him.

Otherwise, invitees with Commenter or Editor access can comment, with limits. They can't mention people, and comments don't trigger email notifications for them. Asking Claude inside a comment is also unavailable, with one exception: in a doc, an invitee with Editor access can do it. As a Commenter, your reviewer wouldn't have that ability.